Building a new Unbounce AI Builder v1 page, or editing an existing one, through Unbounce MCP involves tools such as `create_ai_builder_page`, `edit_ai_builder_page`, `get_ai_builder_document`, `get_ai_builder_catalog` and `create_ai_builder_variant`. Guidance on how to do this kind of building and editing comes packaged in the Unbounce Landing Page Builder plugin from the Claude marketplace, in the skill named `mcp-ai-builder-authoring`.